Charts went missing at a market research agency. An analyst archived a finished session in the morning and found its generated files gone by lunch. The agency runs self-hosted Claude Managed Agents on Docker Compose, and its developer wants to know the cleanup schedule.

On Docker Compose each session has a `/workspace` volume, and the stack removes it, with every file in it, at these times:

- **Archived session:** within about 1 hour.
- **Deleted session:** within about 2 hours.
- **Idle session with no tool call waiting:** 7 days after its last turn.
- **Session ended by a failure:** 7 days after its last turn, even if you archive it.

The analyst's charts fell under the first case. The fix is to move results out before archiving, by having the agent upload them or run `git push`, or by downloading the session's outputs through the Files API.